The `/revise-claude-md` command in Anthropic's claude-md-management plugin sets a brevity rule for the additions that Claude drafts for CLAUDE.md, the project memory file: "Keep it concise", with one line per concept. Its stated reason is that "CLAUDE.md is part of the prompt, so brevity matters." Each addition pairs a command or pattern with a brief description, in this format:

`<command or pattern>` - `<brief description>`